The Rapid7 Bulk Export plugin, listed in the Claude marketplace, works in three stages. It first connects to the Rapid7 Bulk Export API to fetch vulnerability and asset data. It then loads that data into a local DuckDB database. Finally, it exposes SQL query tools, which are intended for AI-powered security analysis. The plugin shares its name with the API that it calls.